**Nothing to store after a link that worked**

A customer can be linked while your back end holds neither the connection ID nor the OAuth tokens, because a timeout dropped the exchange response. In the Linked billing beta, look at the scopes you asked for. A request that included `offline_access`, the scope for a refresh token, calls for the procedure to link a customer again. Otherwise, another approval with an unchanged scope yields a new access token and the existing connection ID. That simpler path is for `billing:attribution` alone.